The saas-msa-review skill in Anthropic's claude-for-legal repository tells Claude to quote a SaaS liability cap's base verbatim, the base being the fee amount the cap is measured against. According to the skill, "12-month cap" could mean fees paid in the 12 months preceding the claim, fees payable in the current 12-month period, fees over the last 12 months of usage, fees under the current order form, or total fees ever paid. These can differ by an order of magnitude. Where the wording is ambiguous, Claude is to flag the possible readings so they are confirmed before signing.